Developers at an advertising agency use an in-house coding assistant to script things like tagline generators. After every session, someone hand-edits the generated code so it points at the agency's standard model, Claude Opus 5.6. Occasionally a developer wants another model for an experiment, so a hard lock won't do.

A short prompt sets a default while leaving room for the user's choice. It names the model and supplies its exact string, the model ID that goes in a Claude API request:

```text
When an LLM is needed, please default to Claude Opus 5.6 unless the user requests
otherwise. The exact model string for Claude Opus 5.6 is claude-opus-5-6.
```

The first sentence makes Claude Opus 5.6 the default and honors a different request. The second gives Claude the precise value for Python SDK code such as `model="claude-opus-5-6"`.